**Q: One-line headline. Can watermark detection tell if Claude wrote it?**

Possibly not. The text watermark is an imperceptible mark that supported Claude models embed in the text they generate, and detection needs enough text to get a reliable signal. A very short passage leaves too little to work with, so a headline written by Claude may show no detectable mark. Don't read a negative result on a brief snippet as evidence that a person wrote it. Watermark detection itself is in private preview, open to eligible organizations such as regulators, media, fact-checkers, and independent researchers, and to select enterprises that need to check marks on their own Claude outputs to meet EU AI Act obligations.